Reading `"86400.000000"` as dollars would overstate a claude.ai project's cost a hundredfold, because the figure is $864.00 USD. The unit is cents, and the value arrives as a string with decimal places. A $300 row would likewise read `"30000.000000"`. This convention applies to `amount` and `list_amount` in cost rows of the Usage and Cost Analytics API, such as those in the beta Claude Enterprise report by project and project tag.